Four steps take a Zoom cloud recording from a finished meeting into a developer's own storage. The app first subscribes to webhooks, meaning event notifications from Zoom, that relate to recordings. On receiving one, it fetches the recording files through the recordings endpoints. It then downloads those files with authenticated requests, and finally it stores them in its own system while tracking status. This sequence is the high-level outline given by "Recording Pipeline (Webhook -> Download -> Store)", an example in the rest-api skill of the Zoom plugin in Anthropic's knowledge-work-plugins GitHub repository.